**I'm new to fund administration. What was actually slowing Alter Domus down before it started using Claude?**

Manual processing was the main drag on growth, according to Anthropic's case study of the fund administrator. Every capital call, distribution and quarterly valuation reached Alter Domus as a document that a person had to read, key in and check before anything could move, and each new fund added more of them. That meant more people entering data and experienced specialists doing work that did not need their judgment. Finding information was also slow. Policies, procedures and client guidance were spread across different systems, funds and jurisdictions, so specialists spent longer locating the right answer than acting on it.